**Context editing gives Claude Sonnet 5.6 no warning**

Context editing is a beta feature of the Claude API that can clear old tool results from a conversation. Claude Sonnet 5.5 receives a warning before the clearing happens. Claude Sonnet 5.6 receives none, and the API reports no error for this difference. When you move an agent that uses context editing to Claude Sonnet 5.6, verify that it saves the tool results it needs early enough, before they are cleared from the conversation.